Kenji is starting a small streetwear label. He expects to fiddle with sizes, colors and print areas often, and he wants a sign that a chat-based tool deals with those shop details.

The Fourthwall plugin for Claude lets users make custom apparel and sell it online with Fourthwall. Among the tools on its Claude marketplace listing are these five, each with the `ecommerce_` prefix:

```
ecommerce_activate-promotion
ecommerce_add-design-region
ecommerce_add-draft-colors
ecommerce_add-draft-sizes
ecommerce_apply-draft-to-product
```

Each name puts an underscore after `ecommerce` and hyphens between the remaining words. Three mention a draft: `ecommerce_add-draft-colors`, `ecommerce_add-draft-sizes` and `ecommerce_apply-draft-to-product`. The others name a design region and a promotion. For Kenji, colors, sizes and design regions all appear in the tool names, in line with the listing's mention of previews for different colors and design placements.